At 2 a.m. an on-call engineer is triaging a paging alert with Claude in a Slack thread, and every second spent waiting for a reply feels long. Cost is not her concern tonight.

Claude Tag's fast mode is built for this trade. It produces output more quickly in a thread while charging more per token, and it is the same fast mode that Claude Code has. A thread handling a live alert is a typical fit, because response time outweighs spend. For work where cost matters more than speed, standard speed is the better choice. An Owner must allow fast mode for the organization before she can use it; after that, `@Claude !fast` in the thread turns it on.